**The chat capability in Claude Enterprise custom roles**

The chat capability governs access to Claude's chat interface for members whose role is set to "Custom" in a Claude Enterprise organization. It is enabled by default in all custom roles. If an admin toggles it off for a role, members in that role don't see the chat interface and land on their settings page when they sign in. Other products the role grants, such as Cowork or Claude Code, remain accessible from that settings page and from the relevant apps.